A support engineer at a university gets a ticket: a staff member says their role can't use a connector tool that a colleague can. Tomás wants to check from his terminal what the role actually grants, without writing a program first.

His organization is on Claude Enterprise, which is the only kind that can use the RBAC Roles API, so one curl command against the Claude API's List RBAC Role Permissions endpoint is enough. With the role's ID in `RBAC_ROLE_ID` and his key in `ANTHROPIC_API_KEY`, he runs:

```bash
curl https://api.anthropic.com/v1/organizations/rbac_roles/$RBAC_ROLE_ID/permissions \
    -H 'anthropic-version: 2026-10-21' \
    -H "Authorization: Bearer $ANTHROPIC_API_KEY"
```

The reply lists the role's permissions, 20 per page by default. Each pairs an `action` with the `resource` it applies to, so Tomás can look for entries that concern the connector.